**Claude plan chats and Console API keys in Claude Code 2.1.348**

Claude Code 2.1.348 changed VS Code and `claude -p` so that they stop before a chat from a Claude plan continues on a Console API key. There are ways to go on from that stop. In VS Code, the user runs `/fork`. With `claude -p`, the user passes either `--fork-session` or `--allow-account-switch`.